Agent memories in Claude Managed Agents on Amazon Bedrock (a beta API) are kept in a container that has a name of its own. To connect such a container to a session, a developer attaches it through `resources[]`. The container is called a memory store, and in API responses its `type` field reads `memory_store`.